**What happens to work in folders outside the allowlist during migration?**

*Claude Desktop, cloud provider to Claude Enterprise. Some folders aren't in `allowedWorkspaceFolders`. What do users end up with?*

It depends on the item:

* Sessions migrate without the unlisted folders.
* Projects get a new, empty folder in place of the old one, created in the `Projects` folder inside the Claude files folder (by default `~/Claude`, or `~/Documents/Claude` on older installs).
* A project that already sits directly in that `Projects` folder keeps its folder, and a project that had no folder receives one there.
* Scheduled tasks and Code sessions hold on to their folders, but they can't do any work in a folder that's off the list.